**Tracking Zoom participants and finished cloud recordings**

An integration may need to know when people enter or exit a Zoom meeting, or when a cloud recording is done processing. The partner-built Zoom plugin for Claude names a webhook event for each of these moments in its meeting-lifecycle example. The end of cloud recording processing is reported by `recording.completed`. Someone leaving is reported by `meeting.participant_left`, while someone arriving is reported by `meeting.participant_joined`.